A product manager ran out of weekly usage just before a planning sprint. He has been keeping notes on when he sends his first message each week, guessing that the seven-day clock starts from that moment, and his predictions keep missing.

His guess is wrong for the Claude Team plan. For both Standard and Premium seats, weekly limits reset at a fixed time each week that is assigned to the account. The reset day and time stay the same no matter when he starts using Claude or when the subscription began, so delaying his first message changes nothing. Each cycle gives him the full weekly allowance.

He can drop the notes and open Settings > Usage, which shows his next reset time, then schedule the heavy planning work around it.